"Frequency and severity" are the two measures worth naming in a Claude Cowork prompt that synthesizes customer feedback into themes. Asking Claude to count how often each theme shows up and how severe it is hands Claude the ranking criteria. The themes then come back ordered by what matters to planning, instead of being sorted only by how often they came up.